An infrastructure engineer has 6,000 words of deployment knowledge and must decide which parts deserve a place in the main instruction file of his Claude Code plugin skill. The skill-development skill in Anthropic's plugin-dev plugin sets both a content list and a size limit for that file, SKILL.md. Since SKILL.md is always loaded when the skill triggers, it should include:

- Core concepts and overview
- Essential procedures and workflows
- Quick reference tables
- Pointers to references/examples/scripts
- Most common use cases

The stated length is "under 3,000 words, ideally 1,500-2,000 words". His draft is double the upper figure, so he keeps the overview, the essential procedures and the common cases in SKILL.md. The detailed remainder moves to the references/ directory, which is loaded as needed, and SKILL.md points to those files.